A sole IT administrator at a logistics startup has registered an app in Microsoft Entra so that Claude can reach company mail and files straight from staff laptops. Now he is wondering what to enter on the Claude side, and how to limit Claude to the reading and writing that dispatchers actually need. The startup runs Claude Desktop on third-party inference.

He is configuring the local Microsoft 365 connector, which is built into the desktop app and runs on each user's device. Setup uses two values from his organization, `tenantId` and `clientId`. The limits come from two other settings, `scope` and `toolPolicy`, with which an administrator chooses what Claude can read and what it can write. Write actions, such as sending mail or Teams messages, also depend on the write scopes approved in Microsoft Entra.